A batch job and a chat application that run in the same Claude Platform workspace get identical treatment, even if they call different models: both are covered or neither is. Covering just the chat application means giving the two workloads separate workspaces, and the covered one can't be the Default Workspace, which is unable to use the feature. This all-or-nothing workspace scope is how Enterprise Frontier Safeguards (EFS), currently in beta, is applied.